`requireMention` is a field inside each group entry of `access.json`, the config file of the Telegram plugin for Claude Code. Set to `true`, it makes the bot respond only to @mentions and replies in that group. Setting it to `false` is not enough alone: the bot's privacy mode, Telegram's server-side filter on group messages, must also be disabled through BotFather.

```jsonc
"-1001654782309": {
  "requireMention": true,
  "allowFrom": []
}
```